A systems integrator follows a vendor's manual and gets odd results. One setting seems to do nothing, another starts with a different value than the manual says, and a colleague mentions a flag the manual never lists.

All three are doc-vs-code mismatches, meaning places where documentation and code disagree. The Claude Security plugin for Claude Code captures them in step 1 of its Configuration Interaction Audit, stage 3 of the attack-surface-analysis skill. While inventorying the runtime configuration, Claude is told to record such mismatches immediately. Three kinds are named: undocumented options, options accepted but never read, and wrong documented defaults. The inventory is drawn from the parser code, with documentation serving only as a source of intent claims, so the two can be compared option by option.